# Code review: the tool loop of a Rust MCP client for Claude

A contributor submitted this draft for a Rust chatbot that passes Claude's `tool_use` blocks (requests to run a tool) to a Model Context Protocol (MCP) server through rmcp:

```rust
loop {
    // tool_uses collected from the response
    let tool_use = &tool_uses[0];
    let input = tool_use.get("input").cloned().context("no input")?;
    let params = CallToolRequestParams::new(name.to_string());
    let tool_result = session.call_tool(params).await?;
}
```

**The loop has no bound or exit.** Use `for _ in 0..MAX_TOOL_TURNS`. On each pass, gather `text` blocks into the final output, gather `tool_use` blocks for execution and ignore other types. Return the joined text once a response arrives without any `tool_use`.

**Only the first call runs.** One response can hold several `tool_use` blocks. Execute all of them and collect their results, reading `name`, `id` and `input` from each.

**A missing `input` should not abort.** Default it to `{}`.

**The arguments are dropped.** Add them with `.with_arguments(arguments)` whenever the input is a JSON object.

**The `?` on `call_tool` ends the query.** A rejected call is the model's mistake to correct, and each `tool_use` still needs a matching `tool_result`. Report the failure back to Claude and continue.

The revised body of the loop over `tool_uses`:

```rust
let input = tool_use.get("input").cloned().unwrap_or(json!({}));
let mut params = CallToolRequestParams::new(name.to_string());
if let Some(arguments) = input.as_object().cloned() {
    params = params.with_arguments(arguments);
}
let tool_result = match session.call_tool(params).await {
    Ok(result) => result,
    Err(error) => {
        final_text.push(format!("[{name} failed: {error}]"));
        tool_results.push(json!({
            "type": "tool_result",
            "tool_use_id": id,
            "content": format!("Tool call {name} failed: {error}"),
            "is_error": true,
        }));
        continue;
    }
};
```